**Q: I manage a sales team and I'm curious. What did the person who built Anthropic's internal sales plugin say it actually changes for reps day to day?**

Jared Sires, who built the Sales plugin that Anthropic's sales team uses in Claude Cowork, described the benefit as a change in where reps spend their time. In his words: "Our sales people can get back to having meaningful conversations instead of going to update all these different applications." The plugin he was describing bundles skills with connectors to the tools reps already use, including Salesforce, Intercom, Gong, Google Calendar, Gmail, Google Drive and BigQuery. The statement is Sires's own view of the plugin's effect, quoted in Anthropic's June 5, 2026 article about his work.